A nonprofit fundraiser looks up a possible donor by a name she half remembers from a conference, and the lookup finds no match. The Apollo plugin's enrich-lead skill has a fallback for this.

The first attempt uses `mcp__claude_ai_Apollo_MCP__apollo_people_match`, the tool that matches a person from identifiers such as name, company or email. If that match fails, the skill tells Claude to try `mcp__claude_ai_Apollo_MCP__apollo_mixed_people_api_search`, Apollo's people search, with looser filters. Claude then presents the top 3 candidates and asks the user to pick one. After the pick, Claude re-enriches, running the lookup again for the chosen person.

The fundraiser makes the choice among the three herself, and the contact card is then built for the person she selected.